**Default `query()` options and skill locations**

Called with its default options, `query()` in the Claude Agent SDK loads two filesystem setting sources, user and project. That makes Agent Skills (`SKILL.md` files) available from three kinds of places:

* `~/.claude/skills/`
* `<cwd>/.claude/skills/`, where `<cwd>` is the session's working directory
* `.claude/skills/` in any parent directory of `<cwd>`, stopping at the repository root